**Q: My project is already running, so I'm mostly curious about the middle of the scientific-problem-selection framework in Anthropic's Bio-Research plugin. What are Skills 5 through 7?**

A: These three are the ones the skill draws on for navigating a current project. Skill 5, Decision Tree Navigation, plans decision points and what the framework calls the "altitude dance." It helps you navigate between execution and strategic thinking, takes 2 days and produces a Decision Tree Map. Skill 6, Adversity Response, prepares for crises as opportunities, and its output is an Adversity Playbook, again in 2 days. Skill 7, Problem Inversion, is for navigating around obstacles. It is the shortest of the nine at 1 day and yields a Problem Inversion Analysis.